**Someone is selling knockoffs of our product on Etsy. Is a formal letter really the only route the claude-for-legal cease-desist skill will suggest?**

No. When the accused conduct is on a marketplace, the cease-desist skill in Anthropic's ip-legal plugin tells Claude to flag the platform's own brand-protection or IP-infringement reporting path. The skill describes that path as a faster, cheaper parallel track that needs neither a cease-and-desist letter nor litigation. The marketplaces it lists are Amazon, Etsy, eBay, Alibaba, TikTok Shop, AliExpress, Walmart Marketplace and Shopify-hosted storefronts, so an Etsy listing falls squarely within it.